**Where do I register a callback URL on a self-hosted Claude Managed Agents server?**

*I want the server to ping my backend when something happens in a session, the way webhook notifications work on the hosted service. I can't find the setting. Is it hidden in the server config?*

You can't find it because webhook notifications aren't available there: a self-hosted Claude Managed Agents server sends no webhooks. They aren't among the features that a server setting turns on.

Two mechanisms cover what you'd use them for. To learn what a session is doing, have your backend follow it on the event stream, which is the same one that the hosted service uses. To get work to your workers, have them poll for it.